Setting `async_tools` to `{"type": "enabled"}` when creating a session turns on async tools in Claude Managed Agents (beta). With them on, the agent can go on working and respond to messages while its tool calls are still running. They also change the way your client answers tool calls, so learn how async tools work before enabling them. The field is named `asyncTools` in the Java and PHP SDKs and `AsyncTools` in the C# and Go SDKs.